Text resembling a secret key in your current folder is searched for by default during Claude Code's security check of a Claude Managed Agents (beta) agent. You can ask to skip that search, and matches appear as file names only. The rest of the check starts by fetching "Secure your Managed Agents deployment", followed by reading the agent, recent sessions, scheduled deployments, and the environments and vaults those rely on. The bundled `claude-api` skill runs all of this as `/claude-api managed-agents-secure`.